An interactive fiction studio shows Claude's narration to players as it is being written. The studio now wants those calls to go through AWS, and the lead developer has blocked out a week to rewrite the payload builder and the stream parser.

Both pieces can stay. Claude in Amazon Bedrock accepts the request body shape of the Claude API, with fields such as `model`, `max_tokens` and `messages`. It streams with standard SSE (server-sent events). The address is what changes, and it contains the AWS region:

```
https://bedrock-mantle.{region}.api.aws/anthropic/v1/messages
```

For `us-east-1`, that becomes `https://bedrock-mantle.us-east-1.api.aws/anthropic/v1/messages`. A body for Claude Opus 5.5 looks like this:

```json
{
  "model": "anthropic.claude-opus-5-5",
  "max_tokens": 1024,
  "messages": [{"role": "user", "content": "Describe the lighthouse at dusk."}]
}
```

Authentication is AWS-native, through a Bedrock service role, an assumed IAM role or a bearer token.